An engineer has a reported regression in Anthropic's Terraform provider and wants to watch Terraform produce it in his own terminal, so that he can study it directly.

Findings from `tfcompat`, the compatibility tool in anthropics/terraform-provider-anthropic, can be reproduced by hand. Each finding names its stage and file. He goes to that stage's workspace under `-work/new/`, where `-work` is the tool's working directory; a `parts/` file is in `<stage>-parts-new/`. There he runs the following, with NEW being the newer checkout:

```sh
tfcompat serve NEW
```

The command prints an `export` line. In a second shell in that directory, he runs that line, then one of these:

```sh
terraform validate
terraform plan -refresh=false
```

For a finding from the `destroy` stage, he adds `-destroy` to the plan command.